A real-estate listing assistant keeps a tailored system prompt and tool list for each Claude model. When a chat changes models, the app swaps those in too, and some requests now come back with a 400 error.

The swap is the thing to remove. On a model with preserved thinking, such as Claude Opus 5.6, a thinking block sent back to the Claude API is tied to `system`, `tools` and every earlier message. Changing any of them makes the block fail the prefix check, and such a request can get a 400 error.

The developer should change the model ID while holding the system prompt, tools and earlier messages the same. One exception exists: a move to a model that doesn't accept system messages. Any switch can pick such a model, including one made by a router or fallback, so the app needs to account for that case.